**Why a deal profile reports margins next to dollar amounts**

A buyer in an acquisition is judging how efficient a company is and how much cash it could generate. For that reason, S&P Global's tear-sheet skill holds that margins and free cash flow (FCF) conversion count as much as sheer size. Its banking profile reports absolute amounts for revenue, gross profit, EBITDA, operating income, net income, capex and free cash flow, together with four percentages: revenue growth, gross margin, EBITDA margin and FCF margin. These metrics make up the Financial Summary table of the IB/M&A tear sheet.